An admin searching Claude Tag's **Add a connector** list for BigQuery will not find it there. Services marked (custom) in the connection guides are left out of that list and have to be added through **Custom connector**, using the steps in the service's guide, and BigQuery is marked this way. The other service in the Data warehouse category that has a Claude Tag guide is Snowflake.